**Q: If we set a short retention period in Claude Enterprise and lengthen it later, do the old chats come back?**

No. You can change the data retention period in Claude Enterprise whenever you like, but conversations that were already deleted under a shorter window are gone for good. Extending the period afterward doesn't restore them. That is why data retention counts as one of the four hard-to-undo settings in a rollout, even though the setting itself is adjustable. It's part of the Visibility decision, which covers what you can measure and how long data is kept, so think through the window before choosing a short one.